Typing `ant` at a shell prompt runs the Anthropic CLI, the command-line interface to Claude Platform. Its coverage of the Claude API is complete at the resource level: every API resource is exposed as a subcommand of `ant`. Other commands in the same tool include `ant apply` and `ant beta:sessions connect`.